**Worked example: two review cycles on a sample repository**

The Claude Cookbook scheduled repository reviewer, a Python Claude Agent SDK agent, is tried out on `demo_repo/`, where two bugs are planted. `app/config.py` copies the whole environment into its config and prints it, secrets included. `app/math_utils.py` divides by `len(values)` and raises `ZeroDivisionError` on an empty list.

**Run one** is the full baseline review. A JSON schema goes into the `output_format` option, and the answer is read from `ResultMessage.structured_output`, already shaped to it. That schema requires a `review_id` string, a `verdict` of `ok` or `concerns`, and a `findings` array whose items each require `id`, `file` and `summary` strings. A reply could look like this, with illustrative ids and wording:

```json
{
  "review_id": "review-1",
  "verdict": "concerns",
  "findings": [
    {"id": "F1", "file": "app/config.py", "summary": "Prints every environment variable"},
    {"id": "F2", "file": "app/math_utils.py", "summary": "Empty list raises ZeroDivisionError"}
  ]
}
```

**Between runs**, suppose you fix the averaging bug.

**Run two** resumes the first run's session and produces a short follow-up in place of another baseline. It echoes the earlier findings through three added fields:

```json
{
  "previous_review_id": "review-1",
  "previous_finding_ids": ["F1", "F2"],
  "resolved": ["F2"]
}
```

This excerpt omits `review_id`, `verdict` and `findings`, which the follow-up still requires. The finding ids drive the proof. A program compares `previous_review_id` and `previous_finding_ids` with what run one returned, and a match shows that the earlier review was carried forward. Had the reviewer started over, these fields would show it in that run's log line.